**Does batching change what Claude's code runs cost?**

Moving a workload from individual Messages API requests into a batch leaves the price of its sandbox calls unchanged. A developer who has many data files for Claude to analyze with code can keep the code execution tool in the batched requests, because it is supported there. Its tool calls are priced identically on both routes: regular Messages API requests and the Messages Batches API.